**Q: Our authorization server lets clients register themselves, and I locked the allowed callback to port 53280 because I thought Claude Desktop always uses it. Is that right?**

Not always. Port `53280` is the default for OAuth sign-in to managed MCP servers, the ones an administrator adds, and the normal redirect URI is `http://127.0.0.1:53280/callback`. Starting with Claude Desktop 20.24353.0, though, the app registers its own OAuth client with a different port when `53280` is already in use or when Windows reserves it.

For that reason, an authorization server where clients register themselves (dynamic client registration) should allow any port of `127.0.0.1` rather than `53280` alone.